**Finding out what auto mode denied in Claude Code**

*Question:* Auto mode denied something a few minutes ago. Where can I look at what it turned down, and can I change the rules its classifier follows?

*Answer:* Both live in the dialog that the Claude Code command `/permissions` opens (the alias `/allowed-tools` gets you to the same place). In that dialog you can review recent auto mode denials. For the rules, switch to the tab labeled **Auto mode**, where the auto mode classifier rules can be viewed and edited.

This is the same dialog that holds your allow, ask, and deny rules for tool permissions. If you work in the desktop app, edit your settings files instead.